**What you do with a `self_hosted` environment ID**

The `self_hosted` environment represents a self-hosted sandbox in Claude Managed Agents (beta): the setup where a worker program that you run carries out the agent's bash and file tool calls on your machines. You create the environment, then reference its ID in new sessions and deployments. The agent itself is kept as it is, because the model, prompt, and tools are set on the agent and not on the environment.